# The `/policy-diff` Skill in Anthropic's Regulatory Counsel Plugin

Anthropic's GitHub repository anthropics/claude-for-legal contains a plugin named regulatory-legal, also called the Regulatory Counsel plugin. Among its skills is `/policy-diff`, which takes one specific regulatory change and compares it with an organization's indexed policy library. The comparison answers two questions: which policies the change touches, and what gap lies between "what the reg now requires" and "what the policy says."

The skill is intended for the moment a regulation has changed. Requests such as "diff this reg against our policies", "which policy does this affect" or "gap analysis" call for it, and so does a handoff of a material item from reg-feed-watcher, another skill in the plugin. Its argument is the name of a regulation, or regulation text or a summary that the user pastes in.

Claude is instructed to begin by loading the policy library index, a list of policies with their locations and owners, from this file:

```
~/.claude/plugins/config/claude-for-legal/regulatory-legal/CLAUDE.md
```

From there it extracts requirements from the regulation, matches them to the indexed policies, and produces a gap analysis, requirement by requirement, that identifies the policy in need of updating.

Extraction is Step 1 of the workflow. Every discrete new or changed requirement gets its own row in a four-column table:

| # | Requirement | Effective | Citation |
|---|---|---|---|
| 1 | [what it requires] | [date] | [section] |

The skill demands specific entries. "Enhanced disclosure requirements" does not count as a requirement, whereas "Must disclose X in Y format at Z point in the flow" does.